Section 9.4.4, Safety Analyses, of a protocol generated by Anthropic's clinical-trial-protocol skill (anthropics/life-sciences repository) codes all adverse events (AEs) with MedDRA by System Organ Class and Preferred Term. Summary tables give n and % of participants with any AE, treatment-related AEs (Possible, Probable or Definite), CTCAE Grade 3–4 AEs, serious AEs, AEs leading to dose reduction, AEs leading to treatment discontinuation, and fatal (Grade 5) AEs. Comparison between arms is descriptive only, with no formal statistical testing, though a risk difference may be calculated if clinically relevant.